`scripts/ops` is the route for running the `openshell-policy/` demo of anthropics/claude-quickstarts on a Mac where endpoint security blocks OpenShell's binaries. In that arrangement, described under "Running the gateway in Docker" in the demo's README, the gateway runs in a container and everything else goes through `scripts/ops`. Commands that need the user's API credentials take `OPS_ANT_PROFILE=1`: these are `make demo`, `make reviewer`, and `agentpolicy stop` or `resume`. `make dispatcher` never takes it.